An on-call engineer at a news publisher, Leila, is cleaning up a test agent on Amazon Bedrock. The Terraform run ends with `Cannot tell whether the resource exists`, and the agent is still listed in state. She asks what went wrong.

The Anthropic Terraform provider produces this message with `platform = "bedrock"` in two cases. One is that the AWS account doesn't have Claude Managed Agents in the region set by `aws_region`. The other is that the Amazon Bedrock project named in `workspace_id` doesn't exist. In either case, a run that reads or deletes a resource stops with that message and keeps the resource in state.

Leila has two things to verify: that Claude Managed Agents is available to her account in `aws_region`, and that the project ID is right, since the provider doesn't check that the project exists.